**Checklist: taking a C# project off the `files-api-2025-04-14` header**

Projects that adopted the Claude Files API early may still send the beta header `files-api-2025-04-14`. The API has since left beta, and such code should be moved to the regular client. Work through these items in order.

1. **Confirm the package version.** Calling the Files API without the header takes Anthropic's C# SDK 12.41.0 or newer, so upgrade before changing anything else.
2. **Remove the header.** No beta header belongs on file calls any longer.
3. **Route file operations through `client.Files`.** The types that go with it, among them `FileUploadParams` and `FileMetadata`, come from `Anthropic.Models.Files`, so add that `using` line.
4. **Bring uploads into the current shape.** `Upload` takes a `FileUploadParams` and gives back a `FileMetadata`, whose `ID` identifies the stored file:

```csharp
using System;
using System.IO;
using Anthropic;
using Anthropic.Core;
using Anthropic.Models.Files;

AnthropicClient client = new();

FileMetadata meta = await client.Files.Upload(new FileUploadParams
{
    File = new BinaryContent
    {
        Stream = File.OpenRead("doc.pdf"),
        FileName = "doc.pdf",
        ContentType = new("application/pdf"),
    },
});
Console.WriteLine(meta.ID);
```

5. **Recheck anything that reads expiry.** A file can be given an expiry time at upload, and the metadata reports that time as `ExpiresAt`. The two request styles report it differently. With the beta header, the field comes back only for files that have an expiry set. Through `client.Files` with no header, a file without an expiry shows `ExpiresAt` as `null`. The upload above sets none, so `meta.ExpiresAt` is `null`, and migrated code should treat that value as "this file has no expiry."